`workflow_run.status_idle` and `workflow_run.status_running` are not guaranteed around an interrupt in Claude Managed Agents (beta). These events normally tell a client that a dynamic workflow run, the multi-thread work an agent starts in a session, has paused or is executing. When the pause follows an interrupt, the idle event might not be sent. When the run resumes after an interrupt, the running event might not be sent either. Resumes after a pause at the session budget differ: each of those does send `workflow_run.status_running`.